**The August 19 date for older Cowork artifacts**

August 19 is the date that Anthropic's claude.com changelog attaches to older work in Claude Cowork. Cowork now makes standard artifacts, which work like any other artifact in Claude, so people may wonder what happened to their earlier creations. Those made before that date can still be found in the Artifacts view, and they continue to function. These earlier items are called live artifacts.